Nine read-only attributes make up one row of the effective spend-limit report in the Anthropic Terraform provider, which is in public beta. Five are strings: `amount`, `currency`, `period`, `period_to_date_spend` and `spend_limit_id`. The remaining four hold nested attributes: `actor`, `auto_raise`, `scope` and `source`. A row with this shape is one element of the `items` list on the `anthropic_beta_effective_spend_limits` data source.

```hcl
data "anthropic_beta_effective_spend_limits" "report" {}

output "limit_ids" {
  value = [for row in data.anthropic_beta_effective_spend_limits.report.items : row.spend_limit_id]
}
```